Adaeze, a hydrologist, alternates between two lab servers and is about to hand one over to another group. She wants today's analysis on the server she is keeping, and she wants the other one cut off from every chat.

In a new Claude Science chat, Claude asks to use the remote machine she used last. Selecting **Allow** accepts it. If the suggestion is the wrong server, she connects a different one from **Add compute**.

For the handover, she goes to **Remote compute** at claude.ai/science. There she can see her machines and get the steps to disconnect one from all chats. Disconnecting matters for machines linked with remote control, Claude Science's one-command HTTPS connection, because a machine that merely sleeps or goes offline can reconnect to a chat by itself, even days later, until she disconnects it.